Zeeg is a plugin listed in the Claude marketplace. It lets a user work with three parts of their Zeeg setup from inside Claude: scheduling, the CRM (the records of people and companies), and Zeeg's AI phone agents. With the plugin added, a user can book and move meetings, keep CRM records clean, and review and tune the voice agents.